**Seeing the agent save what it says it saved**

Chloe tests a cosmetics assistant before launch. It tells her, "I've saved your preferences," and she wants to see the reads and writes themselves as they happen.

The assistant runs on Claude Managed Agents (public beta) with a memory store, a container of text files mounted at `/mnt/memory/{store-name}`. Its tool activity arrives in the session's event stream as `agent.tool_use` events. Chloe inspects each event's `input` and looks for `/mnt/memory/` in the `file_path` or `command` field. The event's `name` gives the tool used.

With `stream` opened by `client.beta.sessions.events.stream(session_id)` in the Anthropic Python SDK:

```python
for event in stream:
    if event.type == "agent.tool_use":
        inp = event.input or {}
        target = inp.get("file_path") or inp.get("command", "")
        if "/mnt/memory/" in str(target):
            print(f" [memory] {event.name}: {target}")
    elif event.type == "session.status_idle":
        break
    elif event.type == "session.status_terminated":
        break
```

A saved note prints as a line like `[memory] write: /mnt/memory/shopper-preferences/preferences.md`.